A data engineer, Rafael, has an agent that reads files and runs shell commands. His console shows nothing about a command until Claude has written it out in full, and he'd like to watch it take shape.

By default, the Claude Agent SDK yields a complete `AssistantMessage` for a tool call only after Claude finishes generating that block. Enabling partial messages makes tool calls stream incrementally, so Rafael can track when tools start, receive their input as it's generated, and see when the calls complete. In Python the option is:

```python
options = ClaudeAgentOptions(
    include_partial_messages=True,
    allowed_tools=["Read", "Bash"],
)
```

The TypeScript equivalent is `includePartialMessages: true`. The SDK then adds raw API events to the usual messages, as `StreamEvent` objects in Python or messages of type `stream_event` in TypeScript. These events cover the main session only; token-level deltas from subagents aren't forwarded.